Imagine a workload whose identity token expired two minutes ago and was never replaced on disk. Its Workload Identity Federation exchange with Anthropic fails with `401 authentication_error`, since two minutes is well beyond the 30-second skew allowance. Confirm that the identity provider keeps projecting new tokens and that the Anthropic SDK rereads the token file. The value that failed the check is the JWT's `exp` claim.